**The result of `reloadPlugins()` with `addPlugins`**

`reloadPlugins()` in the TypeScript Claude Agent SDK returns a result whose `plugins` array covers every plugin in the session. This example, which needs v0.3.301 or later, adds a directory through `addPlugins` and prints each path. The variable `q` is the `Query` object that `query()` returned.

```typescript
const result = await q.reloadPlugins({
  addPlugins: [{ type: "local", path: "/home/user/plugins/another-plugin" }]
});

console.log(result.plugins.map((plugin) => plugin.path));
```

A successful load puts `/home/user/plugins/another-plugin` in the printed list. If the path is absent, or the call rejects, there was a loading problem.